# How to start and poll a task with the MCP Tasks Extension

The Tasks Extension for the Model Context Protocol (MCP) lets a server answer `tools/call` with a task handle that the client polls. These steps follow SEP-2663 (created 2026-04-27, status Final). A Final SEP records the design as accepted, and the current MCP specification is authoritative for later changes.

**1. Declare support on the call.** The declaration goes in `params._meta` of the `tools/call` request:

```json
{
  "jsonrpc": "2.0",
  "id": 2,
  "method": "tools/call",
  "params": {
    "name": "hello_world",
    "arguments": {},
    "_meta": {
      "io.modelcontextprotocol/clientCapabilities": {
        "extensions": {
          "io.modelcontextprotocol/tasks": {}
        }
      }
    }
  }
}
```

**2. Check whether a task came back.** Declaring support does not force a task, because the server applies its own logic to each request. A server that chooses a task replies at once with a `CreateTaskResult`:

```json
{
  "jsonrpc": "2.0",
  "id": 2,
  "result": {
    "resultType": "task",
    "taskId": "786512e2-9e0d-44bd-8f29-789f320fe840",
    "status": "working",
    "createdAt": "2025-11-25T10:30:00Z",
    "lastUpdatedAt": "2025-11-25T10:50:00Z",
    "ttlMs": 3600000,
    "pollIntervalMs": 5000
  }
}
```

**3. Poll with the task ID.** Send `tasks/get` with the `taskId` from that reply:

```json
{
  "jsonrpc": "2.0",
  "id": 3,
  "method": "tasks/get",
  "params": {
    "taskId": "786512e2-9e0d-44bd-8f29-789f320fe840"
  }
}
```

For as long as the status is `"working"`, each poll returns a regular task response.

**4. Read progress from `status`.** In the SEP's `hello_world` flow, `"resultType": "task"` appears once, on the `CreateTaskResult`. All `tasks/get` responses say `"resultType": "complete"`, including those whose `status` is `"working"` or `"input_required"`. A polling loop should therefore look at `status` to learn whether the work has finished.